**Cross-posting of subagent events**

Cross-posting is what the server does with a subagent's blocking events in a multiagent Claude Managed Agents (beta) session: it also posts them to the primary thread. Blocking events are the tool calls that wait on you, meaning custom tool calls and calls that need confirmation under a permission policy. They are emitted as `agent.custom_tool_use`, `agent.tool_use` or `agent.mcp_tool_use` events.